**Q: Can I turn on streaming for individual requests in a Claude batch so I see tokens early? And set `speed` to hurry it along?**

Neither is allowed. A request inside a Message Batches API batch can't set any of these four things:

- `stream`
- `speed`
- `fallbacks`
- `max_tokens: 0`

IDE autocomplete can mislead you here. The Java SDK's builder may offer a method for one of these settings, but having the method does not make the setting valid in a batch. Leave all four out of each request's params and give `.maxTokens(...)` a nonzero value such as `16000L`. The method `resultsStreaming(batch.id())` is a different thing: it streams a batch's results to your program and has nothing to do with setting `stream` on a request.